Restricting or removing users with high violation rates calls for a way to bring harmful prompts to people's attention inside the company that runs a Claude API deployment. The prompts in question are those that a moderation API, or Claude acting as content moderator, has marked as harmful. Anthropic suggests setting up an internal human review system to flag them, and this makes up its Comprehensive tier of safeguards.